Replacing spiffe-helper with in-code token fetching changes which process asks the Idira Secure Workload Access (SWA) Agent for a JWT-SVID, the short-lived identity token exchanged for Claude API access. The application now asks for itself, and its SPIFFE ID may not be the one spiffe-helper had. Compare the two IDs before switching to a token provider, the function the Anthropic SDK uses for this fetch. Where they differ, update `subject_prefix` on the Workload Identity Federation rule to the workload's ID.